Two colleagues at a logistics firm hit errors from the same company search on the same morning. Ahmed, a new systems administrator, gets `401` on every request. Mei, an analyst, gets `422` on just one filtered query. They wonder whether they share a problem.

The causes are different, according to the Glean API reference in the enterprise-search skill from Anthropic's claude-tag-plugins repository. A `401` or `403` means the credential is not configured or lacks access. Ahmed should check the token that goes in the request header:

```
Authorization: Bearer ${GLEAN_API_TOKEN}
```

A `422` means the query is invalid, for example because of unparseable operators or an unknown enum value, which is a value outside a field's fixed list. Mei should check her query and filter values. For instance, `relationType` in a facet filter is one of `EQUALS`, `ID_EQUALS`, `LT`, `GT` or `NOT_EQUALS`.